A PDF fetch through Claude's web fetch tool can fail because of what the conversation already holds. Earlier PDFs and images are counted together with the new document against the request's PDF page and size limits. If the fetched PDF would take the request over those limits, the `web_fetch_tool_result` block reports an error instead of the document, and dropping the earlier files can clear the way. The error code to look for is `content_too_large`.